**Q: I wrote `initializeTimeoutMs: 60000` in my `startup()` call just to be explicit, since that's the default anyway. Now my slow SessionStart hook causes timeouts. Isn't it the same as leaving it out?**

It isn't the same. In TypeScript Agent SDK v0.3.304 or later, `startup()` gives slow SessionStart and Setup command hooks extra time only when `initializeTimeoutMs` is unset. In that case the time those hooks spend running doesn't count toward the 60-second default, up to 10 minutes in total, so initialization can last 11 minutes at most. Once you supply any value, `60000` included, that number is the limit even while a hook is still running.

```typescript
import { startup } from "@anthropic-ai/claude-agent-sdk";

// Hard 60-second limit, hooks included
await startup({ initializeTimeoutMs: 60000 });

// Hook time excluded, up to 10 minutes
await startup();
```

Remove the parameter and confirm that your SDK version is at least v0.3.304.